The web fetch tool is available on the Claude API at no additional cost. There is no per-fetch fee; the only charge is the standard token cost of the fetched content that becomes part of the conversation context. This differs from the web search tool, which on the Claude API adds $10 USD per 1,000 searches to its token costs.